Before letting a cloud session follow a folder to a different place, look at where the folder is now and where it used to be. Claude Desktop on macOS 14 or later shows you both: the location listed on top is the current one, and the second is the one it had before the rename or move. Review the pair, and only then click **Keep connected** or **Not now** in the renamed-folder prompt.